Suppose a secret sits inside `notes.txt` and you have the deny rule `Read(./notes.txt)` in Claude Code. The file can still be committed, since a deny rule of that kind doesn't exclude anything from the commit. The command's own check looks just at names like `.env`, not at contents. Read through your files for secrets yourself before you type `/ship`.